**Q: We hit `settings_history_limit_exceeded` while reordering groups for Claude Code managed settings. I figured deleting some old group settings would clear it. Will it?**

It won't. This HTTP 400 error means that the organization has reached its settings history limit, a cap on stored versions of its settings documents. Nothing in the API or in claude.ai lowers the count, so contact support.

At the limit, these actions are refused: creating or deleting group settings, creating or clearing the default settings, and reordering. Changing the mode with `POST /v1/organizations/claude_code/managed_settings/configuration` still works, unless the change would copy the organization settings into a new default, as a switch to `rbac_groups` does when there are no group settings and no default. The Claude Code Managed Settings API is a beta for Claude Enterprise organizations only.